Encoding into tokens is what happens to text that Claude is asked to evaluate: a series of characters becomes a series of tokens, the smallest units of a language model, and the model processes those. Someone working at the text level typically never sees them. Tokens become relevant when you examine the exact inputs and outputs of a language model.